**Test plan: a fake dreams backend for unit tests**

Our service drives dreams in Claude Managed Agents (research preview on the Claude API, beta header `dreaming-2026-04-21`). A dream is an asynchronous job that turns a memory store and past session transcripts into a new, reorganized store. Unit tests run against an in-memory fake, which must follow the real rules below.

*States to model*

- `pending`: created successfully and queued.
- `running`: the pipeline is at work.
- `completed`: success, with the new memory store in `outputs`.
- `failed`: the run ended with an error.
- `canceled`: the run was canceled.

*Responses to reproduce*

| Current `status` | Cancel | Archive |
| --- | --- | --- |
| `pending` | becomes `canceled` at once | 400 |
| `running` | becomes `canceled` at once | 400 |
| `completed` | 400 | sets `archived_at` |
| `failed` | 400 | sets `archived_at` |
| `canceled` | no-op | sets `archived_at` |

The Python SDK calls being faked are these:

```python
client.beta.dreams.cancel(dream.id)
client.beta.dreams.archive(dream.id)
```

*Assertions*

1. Archiving leaves `status` as it was, so a `failed` dream still reads `failed` afterward.
2. A second archive call on the same dream succeeds and changes nothing.
3. An archived dream is missing from a default list response but can still be fetched by its ID.
4. The fake has no unarchive method, because the platform has none.
5. After a cancel, the fake changes the `usage` figures on the next couple of reads before holding them steady. On the real platform `usage` might keep moving for a few seconds while in-flight work winds down, so code that records a final token count must poll until the numbers settle.
6. Retiring an active dream takes a cancel first and an archive second; the reverse order hits the 400.